**I don't recognize half the buttons in Claude, and my answers keep falling flat. Who do I ask?**

Ask Claude, which can help troubleshoot itself in three ways. First, ask how a feature works, for instance: "What does Research do, and when would I use it instead of web search?" Second, when the output disappoints, get a sharper prompt by saying, "Ask me questions about what I'm trying to do, then write me a better prompt." Third, take a screenshot of whatever you don't recognize. Claude reads images, so you can drop in a screenshot of any Claude screen and ask what something on it does.